**Q: I pass a second folder to Claude Code with `--add-dir`, and its extra marketplaces and enabled plugins aren't being picked up. Doesn't adding the directory load them automatically?**

Adding it is no longer sufficient. Claude Code 2.1.319 (November 6, 2026) changed `--add-dir` directories so that they contribute these settings only once that directory's own trust dialog has been accepted.

Two settings are involved. `extraKnownMarketplaces` from the added directory waits on that trust acceptance. `enabledPlugins` waits on it in interactive sessions.

The trust dialog that counts is the one for the added directory itself, so accepting the dialog for your main project doesn't meet the condition. Check whether you have accepted the dialog for the folder you passed to `--add-dir`.